A second `user.define_outcome` event has a timing rule in Claude Managed Agents (beta), because a session runs one outcome (a rubric-graded task) at a time. The client sends it only after the earlier outcome's terminal `span.outcome_evaluation_end`, whose `result` is `satisfied`, `max_iterations_reached`, `failed` or `interrupted`. A `needs_revision` result is not terminal, since the agent then begins another iteration. History carries over from one chained outcome to the next within the session.